Name lookups are behind two export errors that a farm-equipment diagnostics team sees in one week, and the team wants to know whether they are the same problem. One reads "Invalid address" and the other "Temporary DNS failure".

They are different delivery errors from the Claude API's OpenTelemetry export, which sends spans to the endpoint of a configured destination. "Invalid address" likely means that the endpoint's hostname doesn't exist, or that it resolves to something other than a public IP address. Check the spelling of the host in the destination and what it resolves to. "Temporary DNS failure" likely means that the lookup itself failed, for instance because the hostname's DNS server answered with an error, so the DNS server is the place to look. After either one, the API retries the delivery later, a limited number of times.